# Short answers for a vendor questionnaire: Claude Platform on AWS

Vendor review forms ask similar questions of any hosted model service. These answers are accurate for Claude Platform on AWS, the Claude API platform billed through AWS Marketplace.

**Operator of the inference stack:** Anthropic.

**Processor of inference inputs and outputs:** Anthropic. Customers are subject to Anthropic's data use terms.

**Data processed by AWS:** Billing and identity metadata, under the marketplace model.

**Is AWS the sole data processor?** No. Organizations in regulated industries that need AWS in that role, or that require FedRAMP High, should use Claude in Amazon Bedrock. Bedrock runs entirely on AWS-controlled infrastructure, AWS is the operating party, and AWS processes the inference data.

**Retention policy:** Identical to the data retention policy of the first-party Claude API.

**Is Zero Data Retention (ZDR) offered?** Yes, on request. An organization contacts its Anthropic account representative to have it enabled.

**Does ZDR extend to all models?** It might not. Covered Models, a group that includes Claude Opus 5.6, require 30-day data retention unless the organization qualifies to use them under ZDR. The account representative answers the question of qualification, so this line on the form depends on both the organization and the model.

**Options without that qualification:** Workloads that need ZDR can stay on a model that is free of the 30-day requirement. There are also other ways to use a Covered Model.